A high school coach is looking at a solver agent's output for a competition inequality. It is full of abandoned attempts and muttered second thoughts, and he wants to know which parts should go on to the checking agent.

The math-olympiad skill in `anthropics/claude-plugins-official` tells Claude to strip three things before any verification: all thinking-block content, all "Let me try..." / "Actually wait..." / "Hmm" prose, and all false starts and backtracking. From each solver's output, only the **Method**, **Proof** and **Answer** sections are extracted. The verifier, the separate agent that checks the proof, therefore gets the problem statement and the clean final argument, and it never sees how the solver got there. The skill's reason is that a visible thinking trace biases a verifier toward agreeing with the solver.